Trigger, context, and steering are the three decisions that attendees of one Code with Claude session are promised they will learn. The session is the one on proactive agent workflows, and its abstract ties the three to routines, the Claude Code feature that it says lets the tool read a developer's repo and open a pull request before the developer's laptop is open. By the abstract's account, those decisions stand behind every routine, including the one it says will be built end to end.